# Test plan for a Claude subagent loop (Python SDK)

**Unit under test:** `run_subagent(model, prompt)` from Anthropic's orchestration mode example for the Claude API. It loops up to `MAX_SUBAGENT_TURNS` times with a bash tool and a `report_findings` tool. Its system prompt casts the model as one agent in a parallel fan-out with a single subtask, and tells it to investigate directly, verify facts with bash instead of guessing, call `report_findings` exactly once and "Return findings, not narration." The code still has to handle responses that depart from that script.

Stub the API response and assert the following.

| Stubbed response | Expected behavior |
|---|---|
| `tool_use` block named `report_findings` | Returns `json.dumps(block.input, indent=2)`; no further request is sent |
| `tool_use` block named `bash` | Calls `handle_bash_block`; the loop goes on |
| `tool_use` block named `grep` | Result content is `unknown tool: grep` with `is_error` true |
| Two `bash` blocks in one response | Both results appear in a single user message |
| `stop_reason` is `pause_turn` | `response.content` is appended as an assistant message, no user message follows, and one iteration is spent |
| `stop_reason` is `max_tokens` | Returns the partial text followed by `(warning: subagent response was truncated at max_tokens)` |
| Any other `stop_reason` besides `tool_use` | Returns the text blocks joined together |
| `pause_turn` or `bash` on every turn | Returns `(subagent hit the turn limit before finishing)` |

For the tool cases, also check the shape of each result:

```python
{
    "type": "tool_result",
    "tool_use_id": block.id,
    "content": output,
    "is_error": is_error,
}
```

The `report_findings` branch sets `output` to `Findings recorded.`, but the function returns the report before that result is appended to the conversation. Stub `handle_bash_block` as well, since the example's real handler executes commands unsandboxed with the launching process's permissions.